### Two different 404s with EFS webhooks

*I assumed any 404 in our Enterprise Frontier Safeguards (EFS) webhook setup on Claude Platform means we lack webhook access. Is that right?*

It depends on which request failed. If you received a `user_profile.program_status_updated` event, tried to retrieve the user profile named in `data.user_profile_id`, and got a 404 error, that customer's user profile was deleted. The error is about the profile, not your access to webhooks.

A 403 or 404 error returned while you are registering the organization webhook endpoint is a separate problem, and the webhook registration fixes are the procedure for it. Logging which call produced the error, profile retrieval or endpoint registration, keeps the two cases from being confused.